**Q: Old regulars have stopped ordering. Can Claude find them and help me win them back?**

Use `/reactivate` in Claude's Small Business plugin. It finds customers who have stopped buying and drafts a personal win-back message for each one. These are drafts, and Claude shows you the result before anything sends.

The command runs three skills: `review-reputation`, whose jobs include spotting customers who have gone quiet; `outreach-composer`, which writes emails that sound like you; and `crm-autopilot`, which keeps your CRM up to date. The plugin is available on Pro, Max, Ultra, Team, and Enterprise plans, on the web or in the Claude desktop app.